**SSH requirements for private Claude Code marketplaces**

SSH cloning of a private plugin marketplace in Claude Code has two requirements, because Claude Code never prompts during the clone. The git host must already appear in your `known_hosts` file, and the key must work without a passphrase prompt. A custom SSH program is honored: if your git setup names one in `GIT_SSH_COMMAND`, `GIT_SSH`, or the git config value `core.sshCommand`, Claude Code runs that program. A private marketplace is a plugin catalog in a repository that needs credentials to clone.